**Decision guide: does a file-transfer question belong to the MCP File Uploads Working Group?**

The File Uploads Working Group of the Model Context Protocol (MCP) concentrates on getting user-selected files to servers. Questions about files moving in other ways sort as follows.

*A server wants to hand the client a small file.* This lies outside the group's scope. MCP Resources and `BlobResourceContents` already cover server-to-client delivery of small files, so use those.

*A tool must return a file that is too large for a JSON-RPC message.* The group covers this, but as a secondary goal. Upload work comes first.

*A tool must return a file that needs authorization to fetch.* This falls under the same secondary download goal, with the same lower priority. Downloads were not part of the initial charter of 2026-04-23. They were added to the scope as a secondary item on 2026-10-21.

*The idea requires changing the MCP transport layer or the session model.* The group does not take on such changes. Both are out of scope.

*The idea uses streaming, chunked transfer, or presigned upload URLs.* The group may evaluate these approaches during its design work. The charter neither requires nor forbids including them in the first SEP (a proposal to change the MCP specification). The working group itself decides whether they land in the initial SEP or in a follow-up.

For downloads, the dividing line is thus size and authorization. Small files already have an answer in Resources, while oversized or authorization-gated files are the cases that the group took on in October 2026.